**Listing capabilities one by one gets rejected**

Hana, an engineer at a logistics startup, wants her agent to have a shell and other ready-made abilities. She names each one in her request to create the agent and gets back a 400 error that mentions "tools".

The troubleshooting list in the launch-your-agent Claude Code skill explains this error for Claude Managed Agents: the built-in tools were listed individually. The fix is the toolset wrapper, a single entry that stands in for the separate ones:

```json
"tools": [{"type": "agent_toolset_20260401"}]
```

If Hana needs to adjust the defaults, the skill says to add `configs` overrides to the toolset. What she must never send are individual entries such as this one:

```json
{"type":"bash"}
```

She replaces her list with the wrapper and sends the agent-create request again.